**Q: New to this. Before I fix anything in my Claude API harness, how do I measure what my history edits are costing under preserved thinking?**

That measurement is Arm 2 of the three-arm eval protocol. Leave the harness unchanged and set `drop_block` in your eval runner's configuration. On models with preserved thinking, such as Claude Fable 5.1, `drop_block` makes the API drop `thinking` blocks invalidated by edits to earlier turns rather than fail the request.

During the run, record `input_transformations` for every response; its entries identify the dropped blocks. Then join those records to each conversation's eval score and token usage. Use the same frozen inputs as Arm 1 (the existing score of today's harness) and Arm 3 (the fixed harness, also run with `drop_block`).